A research agent built with the Claude Agent SDK suits its task for two reasons. First, the question does not hold its own answer, so the agent has to interact with external systems such as search engines, databases and APIs. Second, the workflow cannot be fixed beforehand: whether to look up company financials or regulatory filings depends on what the agent learns about the business model. Competitive analysis, technical troubleshooting, investment research and literature reviews follow the same pattern.